**Q: Admin key vs. OAuth login for org management: aren't they interchangeable? I need to set up a service account for CI.**

They differ on exactly that task. An Admin API key covers everything in the Admin API except service accounts and workload identity federation. To manage service accounts, choose an OAuth token with the `org:admin` scope instead:

```
ant auth login --profile admin --scope org:admin
```

For other Admin API work, such as inviting users, creating workspaces or auditing API keys, the Admin API key is enough. You create one in Claude Console → Settings → Admin keys, and you can recognize it by its prefix, `sk-ant-admin01-`. Only organization admins can create either credential.